`ResourceExhausted` goes with the subscription limit in SEP-3415, the MCP Events Extension created 2026-10-05. The non-normative server SDK guidance fixes when that limit is applied: servers SHOULD enforce it before they invoke `on_subscribe`, the lifecycle hook that sets up an upstream listener, such as joining a Slack channel. With this ordering, a rejected subscription never provisions upstream resources.